**Killing a key from the terminal**

Hana, a solo developer who built a recipe app, has only a shell open on her server when she realizes an old Claude API key must be shut off permanently. She wants one command she can paste.

Revoke API Key, a beta organization endpoint of the Claude API, works from curl as a POST with an empty body and bearer authentication:

```bash
curl https://api.anthropic.com/v1/organizations/api_keys/$API_KEY_ID/revoke \
    -X POST \
    -H 'Content-Length: 0' \
    -H 'anthropic-version: 2026-10-21' \
    -H "Authorization: Bearer $ANTHROPIC_API_KEY"
```

`$API_KEY_ID` holds the ID of the key being revoked, while `$ANTHROPIC_API_KEY` is the credential that authenticates the request. `Content-Length: 0` signals that no body is sent. Hana checks the ID first because the action can't be undone, and she reruns the command if it returns a 5xx error, since the key might still work.